The Voila API plugin for Claude, an integration guide for The Despatch Company's Voila API, supports three shipping workflows. The first is Smart Shipping, in which the courier is selected automatically. The second is Manual Selection, and the third is Bulk Asynchronous processing. These three workflows are named in the plugin's listing in the Claude plugin marketplace.